Educators and facilitators who want to help others learn AI fluency have two courses to pick from in the AI Fluency collection on Claude Academy. The shorter one runs 4 lessons and is called "AI Fluency for pK-12 Train the Trainer". The longer one, with 7 lessons plus 1 quiz, is "Teaching AI Fluency".